Anthropic's 2025 Economic Index found that AI usage differed with a region's level of adoption. High-adoption regions showed diverse applications across education, science and business operations, while lower-adoption countries concentrated over 50% of usage on coding alone. The 2026 State of AI Agents Report adds that organizations tend to diversify beyond their initial use cases as they mature in AI adoption, and calls this worth planning for.